An extraction task expected to return around 200k tokens in one response will not fit within the 128K output limit that Claude Haiku 5.5 has on the synchronous Messages API. It does fit under the beta ceiling of 300k output tokens. Reaching that ceiling means submitting the work through the Message Batches API and attaching the beta header named `output-300k-2026-03-24`.